**Q: In Anthropic Sandbox Runtime, `allowRead` beats `denyRead`. So if I allow `.`, my `.env` files become readable even when I've denied them, correct?**

No, they stay denied. Reads in Anthropic Sandbox Runtime (`srt`) follow a deny-then-allow pattern: access is allowed everywhere by default, you can deny a broad region such as `/Users`, and you can re-allow a specific path inside it such as `.`. That works because `allowRead` takes precedence over `denyRead`. There is an exception, though. A `denyRead` entry that is more specific than the `allowRead` region it falls inside still stays denied. With `allowRead: ["."]`, both `denyRead: ["**/.env"]` and `denyRead: ["./secrets"]` keep their paths unreadable.